**Square's 1099-K in tax-season-organizer**

The tax-season-organizer skill, part of Anthropic's Small Business plugin, notes that Square issues a 1099-K to the business itself for card receipts above the threshold, as PayPal and Stripe do. This form, which comes from the payment processor, is the business's own income reporting and not a contractor's. The skill has Claude note it for the accountant so that the gross receipts on the tax return reconcile to the processors.